# Annotated environment file: adjusting defaults from Claude Code 2.1.354

Some behavior introduced by Claude Code 2.1.354 (December 21, 2026) can be altered with one environment variable. The lines below are alternatives to choose from, since each applies to a different setup.

```bash
# Amazon Bedrock: undo the longer wait
export CLAUDE_STREAM_IDLE_TIMEOUT_MS=300000

# Fullscreen: wrap wide content
export CLAUDE_CODE_HORIZONTAL_SCROLL=0

# Microsoft Foundry: name a model you have deployed
export ANTHROPIC_DEFAULT_SONNET_MODEL="<your deployed model>"
```

**`CLAUDE_STREAM_IDLE_TIMEOUT_MS=300000`.** Two kinds of Bedrock request changed: those made with betas off and those that follow a failed stream. They started waiting as long as 15 minutes and retrying less often. This value undoes the change. An environment that sets `CLAUDE_CODE_RETRY_WATCHDOG` was exempt from it.

**`CLAUDE_CODE_HORIZONTAL_SCROLL=0`.** Wide tables and code blocks in fullscreen became scrollable sideways with the mouse, and `0` wraps them instead. Third-party providers did not get the scrolling. The fullscreen transcript also gained image thumbnails in the same release; those required iTerm2 3.7.9 or later and were left out in tmux and on third-party providers.

**`ANTHROPIC_DEFAULT_SONNET_MODEL`.** Microsoft Foundry's default model became Claude Sonnet 5.6. A Foundry user had two routes: deploy `claude-sonnet-5-6`, or set this variable to a model that is already deployed. The placeholder above stands for that model.